**A short host list still leaves a usable credential**

After cutting an environment down to a single allowed host, you might expect the agent's credential to be harmless. It is not: in Claude Managed Agents (beta) the agent can go on using a credential against that host, since security limits do not substitute for each other. The environment's allowed hosts are one limit of three. The others are the hosts the credential itself allows and its injection location. Together they limit a vault's environment variable credential.